**Q: Why do some CLI tools that work on my laptop fail when Claude Tag runs them against AWS or Google Cloud?**

Agent Proxy, which handles Claude's requests in Claude Tag's federated agent access, changes them on the way out. When a cloud connection covers a request, Agent Proxy replaces the request's `Authorization` header with the connection's credential, and it also rewrites some paths. Both changes stop some requests and tools from working (current behavior, may change). For example, Docker can't log in to an Amazon ECR registry on a host in an AWS connection's **Allowed hosts**, and `gsutil` fails with a `401` error on a Google Cloud connection's hosts. As for paths, `reports//may.csv` becomes `reports/may.csv` in S3 and Cloud Storage requests.